**Worked Example: From Support Questions to a Messenger Install**

Consider a developer who maintains a React app and whose company uses Intercom for customer support. The developer installs the Intercom plugin from the Claude marketplace. This Claude Code integration connects the company's Intercom workspace and provides real-time access to support data in the terminal, where the developer can search conversations, analyze support patterns, look up contacts and companies, generate customer profiles and install the Intercom Messenger.

The developer begins with a broad question, typed in plain language and taken from the plugin listing's examples: "What are the top support themes this week?" A natural-language question about Intercom data is enough to trigger the Intercom Analysis skill. To look at a narrower topic, the developer follows with the listing's other example prompt: "Search Intercom for conversations about billing errors."

Next comes the app itself, which does not yet have the Messenger, Intercom's chat widget. The developer calls the Install Messenger skill and names the framework after the command:

```
/intercom:install-messenger react
```

The command scaffolds a secure Messenger integration for React. According to the plugin's listing, Install Messenger generates production-ready backend and frontend code, and the chat widget it adds uses secure JWT-based identity verification.

A team on another stack could use the same skill for its framework of choice. Besides React, Install Messenger supports Next.js, Vue, Angular, Node.js, Python, PHP, Ruby and more.